**Q: Moving from `server-side-fallback-2026-06-01` to `server-side-fallback-2026-07-01` soon. Some of our fallback entries serialize `speed` as null. Will that matter?**

A: Yes, because the two Claude API betas read `null` differently. Under `server-side-fallback-2026-06-01`, an entry with `speed: null` counts as not set. On a fast mode request, such an attempt runs fast where fast mode is available on the fallback model and has room, and at standard speed otherwise. Under `server-side-fallback-2026-07-01`, `speed: null` makes the attempt run at standard speed.

After your move, the entries that carry `null` will therefore stop running at fast speed. To keep the flexible behavior, leave `speed` off those entries. If standard speed is what you want in server-side fallback, `"standard"` on the entry also gives you that.